**Giving a bid format a consequence**

Suppliers can treat a bid format as optional unless something follows from ignoring it. The consequence to announce in the quote request is restatement: the buyer returns a wrongly shaped bid for the supplier to redo, and does not convert it in-house. Most suppliers fall in line at once, because the ask is reasonable and the other route takes up their time as well, according to the bid-comparability reference in the Claude for Manufacturing plugin's supplier-quote-request skill.